After leaving an investment bank for an in-house deals team at a manufacturer, an analyst drafts his first profile of a possible acquisition. His manager says it reads like a pitch. What should change?

The tear-sheet skill in the S&P Global plugin, part of Anthropic's financial-services GitHub repository, draws this distinction. Its IB/M&A profile, for investment banking and mergers work, tells a strategic story for a pitch. Its Corp Dev (corporate development) tear sheet is an analytical document on strategic fit. It shows how the target's products, customers, technology and operations overlap with or complement the acquirer's.

The difference comes from the audience. Corp Dev readers already know their own company, so they look at the target through one question: "should we buy this, and what would integration look like?" The analyst's rewrite should answer that question rather than tell a story.